Ten minutes of clicking around platform.claude.com have left the builder of a real-estate listing writer empty-handed. She wants to read what was decided about deploying Claude Opus 4.8, and she assumed the write-up would sit among the API guides.

She is searching the wrong site. The deployment decisions for Claude Opus 4.8 are recorded in the model's system card, a document that also holds the safety evaluations for that model. The card is hosted on www.anthropic.com and is not part of the platform.claude.com documentation. Its full address is:

```
https://www.anthropic.com/claude-opus-4-8-system-card
```

One visit therefore covers two subjects: how Claude Opus 4.8 was evaluated for safety, and which deployment decisions were made for it. She can bookmark the anthropic.com link alongside her developer pages.